While reviewing a colleague's pull request, Hana notices that their Mac app tries to enter a meeting immediately after setting up the meeting library, with nothing in between. She wants to confirm whether a step is missing. The Zoom plugin for Claude answers this in its macOS Lifecycle Workflow reference for the Zoom Meeting SDK. In that lifecycle, step 1 is app startup and SDK initialization, step 2 is "SDK auth callback success," and only step 3 is join/start flow selection, the choice between joining a meeting and starting one.

The pull request therefore skips step 2 of the documented order. Hana asks that the join or start decision be moved after the successful auth callback. She also checks the code that comes next, since the reference places meeting controller registration and in-meeting feature activation at step 4, after the join or start flow has been selected.